A `CC-4410` total in a Claude Enterprise report grouped by `cost_code` can combine work from the `research` and `legal` teams. That happens when Market analysis and Contract review share the code `CC-4410` while holding different `team` values. Hiring plans, marked `CC-2075` and `people`, feeds a separate `CC-2075` total. Each claude.ai project here is classified in two categories at once, with a single value in each. The rule comes from project tags (beta): several tags per project, one value for each tag key.